**We set `model_id_prefix` long ago for Amazon Bedrock and never touched it again. Now an agent on a new model won't save in self-hosted Claude Managed Agents. Related?**

It could be. One way that Amazon Bedrock lists a model under another ID is that the model has no inference profile whose ID starts with your configured `model_id_prefix`. The self-hosted server may then fail to find a model newer than its release, and saving the agent returns `model is not supported`.

Compare the IDs of the model's inference profiles with your prefix. If none of them begins with it, map the model ID and restart your servers. If one does match, check the other known cause: the server can't read the model list, which points to list permissions and `inference.list_models`.